A bus driver with three children is budgeting for the school year and wants to know what it costs to trim each child's iPhone to a handful of apps. She also wonders whether she would be signing up for a recurring bill. The listing for Tinyphone, a plugin in the Claude marketplace that keeps only chosen apps on a kid's or a parent's iPhone, gives the terms: "One phone is free; more phones and your own modes need Tinyphone Pro, a single payment." She can try it on her youngest child's phone at no charge. Adding the other two phones requires Tinyphone Pro, and so does creating modes of her own. Pro is paid for once. She also needs Tinyphone for Mac on macOS 27.